`max_uses`, `max_tokens` and `caching` are the three optional fields of the Claude API advisor tool definition (beta). They govern the advisor, the higher-intelligence model that the request's executor model consults for planning. `max_uses` caps consultations per request. `max_tokens` bounds the advisor's total output, thinking plus text, per call. `caching` enables caching of the advisor's own prompt, which is otherwise not cached.

```json
{
  "type": "advisor_20260301",
  "name": "advisor",
  "model": "claude-opus-5-5",
  "max_uses": 4,
  "max_tokens": 3000,
  "caching": {"type": "ephemeral", "ttl": "5m"}
}
```